**Q: Someone told me `/cost` and `/stats` were removed from Claude Code and typing them doesn't do anything now. Is that so?**

A: That's only half the story. Claude Code 2.1.118 merged `/cost` and `/stats` into a single command, `/usage`, but it kept both of the old names as typing shortcuts. Entering either one opens the relevant tab of `/usage`. Your habit of typing `/cost` or `/stats` still gets you to the information under that release; what changed in 2.1.118 is that the two became entry points into `/usage` and stopped being separate commands.